A sailing-club app should answer members' weather questions using its own lookup function. The project already uses Zod schemas, and the developer wants to describe the function's input the same way.

The Anthropic TypeScript SDK's beta helper `betaZodTool` defines a tool, meaning a function the model can call, from a `name`, a Zod `inputSchema`, a `description` and a `run` function. The beta method `toolRunner()` hands the model's inputs to `run` and returns the result to the model.

```typescript
import { betaZodTool } from "@anthropic-ai/sdk/helpers/beta/zod";
import { z } from "zod";

const anthropic = new Anthropic();

const weatherTool = betaZodTool({
  name: "get_weather",
  inputSchema: z.object({
    location: z.string()
  }),
  description: "Get the current weather in a given location",
  run: (input) => {
    return `The weather in ${input.location} is foggy and 60°F`;
  }
});

const finalMessage = await anthropic.beta.messages.toolRunner({
  model: "claude-opus-5-6",
  max_tokens: 1000,
  messages: [{ role: "user", content: "What is the weather in San Francisco?" }],
  tools: [weatherTool]
});

console.log(finalMessage.content);
```

The developer swaps the fixed string in `run` for the club's lookup and reads the answer from `finalMessage.content`.